**Optional or Required: values of a tag's Chats and sessions setting**

The **Chats and sessions** setting belongs to a tag and is found on the claude.ai tags page, https://claude.ai/admin-settings/tags. An owner sets it to **Optional** or **Required**. Either value lets members add the tag to a chat or session that isn't in a project. Eligible Claude Enterprise organizations can then report on that work through the Usage and Cost Analytics API, where chat and session tag reports are in beta.